**`slack_channel_id` and `slack_workspace_id` by position in the request**

`slack_channel_id` holds Slack's own channel ID when it is a query parameter, and the API-issued `slch_` ID when it appears in a request body or a response. `slack_workspace_id` follows the same split: Slack's own workspace ID in a query parameter, the API-issued `slws_` ID in a body or response. Bodies and responses always keep Slack's own IDs under `slack`, as `slack.channel_id` and `slack.workspace_id`. These rules belong to the Claude Tag API, which is in beta for Claude Enterprise organizations only.